Island ferry timetables change often, and a commuter bot keeps up through a fragile scraper that pastes operators' pages into prompts. The team reaches Claude through Claude Platform on AWS and has kept the scraper on the guess that built-in page reading exists only on the Claude API.

The guess is wrong. Claude Platform on AWS offers the web fetch tool, which retrieves webpages and PDF documents, on all models through both the Messages API and Managed Agents. That matches its availability on the Claude API.

For the Messages API, the bot adds an entry to the request's `tools`:

```json
{"type": "web_fetch_20250910", "name": "web_fetch", "max_uses": 5, "citations": {"enabled": true}}
```

If the team later moves to Managed Agents, web fetch is on by default once the agent toolset is added, though `max_uses`, `citations` and `cache_control` are not available there.